**Is it fine to use a regex on the exception text to tell Claude API failures apart? TypeScript, `@anthropic-ai/sdk`.**

No. Never identify an error by matching its message string, whether with a regex, `includes` or an equality test. The Claude API TypeScript SDK throws typed exception classes, and you recognize them with `instanceof`:

```typescript
import Anthropic from "@anthropic-ai/sdk";

function describe(error: unknown): string {
  if (error instanceof Anthropic.AuthenticationError) return "Invalid API key";
  if (error instanceof Anthropic.RateLimitError) return "Rate limited - retry later";
  if (error instanceof Anthropic.APIError) return `API error ${error.status}`;
  return "Not an API error";
}
```

You can still print `error.message` in your logs, but let the class decide which branch runs. Keep the general class `Anthropic.APIError` after the specific ones.